**Q: I've always capped Claude's thinking with `budget_tokens`. The rule is just to keep it under `max_tokens`, right? Claude Opus 4.8 gives me a 400 anyway.**

That rule belongs to older models, where `budget_tokens` must be smaller than `max_tokens` and an equal or larger value gets a 400. Newer models refuse the field altogether. The Claude API answers `budget_tokens` with a 400 on Claude Opus 5.6, Claude Sonnet 5.6, Claude Opus 5.5, Claude Opus 5, Claude Fable 5/5.1/5.2, Claude Opus 4.8 and Claude Opus 4.7. For those, drop the budget and request adaptive thinking:

```json
{ "thinking": { "type": "adaptive" } }
```